**Decision Guide: Which Use of Domain for Anything by WeInc Fits Your Case?**

Domain for Anything by WeInc, a plugin for Claude, covers several situations for someone who owns a domain. All of them require a WeInc account, which can be created at no cost when Claude prompts for sign-in.

**Your content already lives on another service.** Point the domain at it. The plugin accepts any https page, including a Shopify store, a Google Doc, a booking page, a Notion page or a Linktree. Forwarding a domain to any link is free.

**You made a page in Claude.** The plugin can put that page on your own domain.

**You have a WeInc website.** The plugin can put it on your own domain too, but that use is part of Starter, a WeInc offering, and is not the same as free forwarding.

**You have an old domain and a new site.** The plugin can move the old domain to the new site while keeping every path, the part of an address that follows the domain name.

**Your destination is a shortened link, a download, a non-https address or a fake sign-in page.** The plugin refuses all four, so it will not point a domain at any of them.

**You are unsure that the choice will last.** The setting is not permanent. You can change where a domain points, or disconnect it, at any time.